# Worked example: reading a deployment that starts with a PDF and an outcome

Suppose a team has a Claude Managed Agents deployment, a configured instance of an agent, whose initial events include a PDF in a user message and a defined outcome. An engineer looks it up with the `anthropic_beta_deployment` data source of the Anthropic Terraform provider (public beta).

```hcl
variable "deployment_id" {
  type = string
}

data "anthropic_beta_deployment" "example" {
  deployment_id = var.deployment_id
}

output "initial_events" {
  value = data.anthropic_beta_deployment.example.initial_events
}
```

The output exposes the read-only list of events sent to each session immediately after creation.

**Identifying the document.** The engineer follows `user_message.content` to the `document` block, which has three read-only attributes. The `title` gives the title of the document. The `context` holds additional context about the document for the model. The `source` describes the source of the document data.

**Reading the PDF's data.** In this example the PDF was supplied in base64 form, so the relevant path is `initial_events.user_message.content.document.source.base64`. Two strings sit there. The `media_type` is the MIME type of the document, which here is "application/pdf". The `data` string is the base64-encoded document data.

**Checking the revision limit.** The engineer then turns to `initial_events.user_define_outcome.max_iterations`. This number is the count of eval→revision cycles before giving up. A value of 3 matches the default, and 20 is the maximum. If the team had expected 25 cycles, that expectation would be above what the field allows.